**Can I stop people from adding their own plugins in Claude Desktop on 3P? And does that clear out the ones they already have?**

You can stop new additions made through the app, but existing plugins stay. The managed-configuration key is `userPluginUploadsEnabled`, a boolean labeled "Allow user-added plugins" and available since version 1.37937.0 of Claude Desktop on 3P (the app's third-party deployment). With it off, the app hides every option for adding a plugin and refuses uploads.

Plugins that are already installed are neither removed nor blocked, and the same goes for plugins placed on disk outside the app. The key also takes effect only while the app runs in third-party mode.